A developer at a car rental company changes one of three API keys that Anthropic sends to his prompt-checking service. The form shows only the names of the other two, and he assumes their values will carry over when he saves.

They must be typed again. With Inference hooks, the Claude Enterprise feature that asks an AI security server to allow or deny prompts and tool calls, **Custom request headers** let that server authenticate the caller. Up to 16 static headers accompany every verdict request. Their values are stored encrypted and never shown again, so saving any change to the headers requires re-entering every value. He needs all three keys at hand before editing. Changing the endpoint URL clears all stored header values, which keeps credentials from going to a new destination, so he re-enters them after a URL change as well.